# Code review: a first draft of a TypeScript MCP client for Claude

The draft connects a Model Context Protocol (MCP) server to the Anthropic Messages API. The comments compare it with the TypeScript client in the MCP "Build an MCP client" tutorial (TypeScript MCP SDK 2.0.0 or higher).

```typescript
// A: after listTools()
this.tools = toolsResult.tools;

// B: after callTool()
toolResults.push({
  type: "tool_result",
  tool_use_id: toolUse.id,
  content: result.content,
});

// C: in the query loop
if (response.stop_reason === "refusal") break;
```

**A. Rename the schema field.** MCP calls it `inputSchema`, and an Anthropic tool definition needs `input_schema`:

```typescript
this.tools = toolsResult.tools.map((tool) => ({
  name: tool.name,
  description: tool.description,
  input_schema: tool.inputSchema,
}));
```

**B. Convert the result.** MCP content blocks differ from Messages API blocks, so `result.content` cannot be forwarded. Write `toolResultContent(result: CallToolResult)` above the `MCPClient` class, returning `Array<Anthropic.TextBlockParam | Anthropic.ImageBlockParam>`. Images need reshaping, and only when `block.mimeType` is in `SUPPORTED_IMAGE_TYPES`, the set holding `image/jpeg`, `image/png`, `image/gif` and `image/webp`, which are the types the API accepts:

```typescript
content.push({
  type: "image",
  source: {
    type: "base64",
    media_type: block.mimeType as ImageMediaType,
    data: block.data,
  },
});
```

Here `ImageMediaType` is an alias for `Anthropic.Base64ImageSource["media_type"]`. The same function should strip blank text with `content.filter((block) => block.type !== "text" || block.text !== "")`, since the API rejects empty text blocks.

**C. Roll back the history.** Breaking alone leaves the refused query in `this.messages`, and the next question would send it again. Save `const historyLength = this.messages.length` before pushing the query, then restore it and tell the user:

```typescript
if (response.stop_reason === "refusal") {
  this.messages.length = historyLength;
  finalText.push("[The model declined to answer; the query is not kept in history]");
  break;
}
```